**Holding a coordinator's other agents where they are**

An update meant for one agent shouldn't advance its neighbors, yet it can. Claude Managed Agents on Amazon Bedrock, in beta, moves a coordinator's list entry to the newest version of its agent whenever the entry arrives with none specified. To leave the other agents on the versions they use today, copy each one's `version` field (`Version` in C# and Go) into the list that you send.